An HR software vendor summarizes employment agreements with Claude. The team wants a model trained on its own data, and one developer proposes exporting a random pile of agreements to get started. Meanwhile, reviewers have been flagging bad summaries in a chat channel that nobody archives.

Those flags are the better starting point. Fine-tuning, which trains Claude on a custom dataset and is currently available only through Amazon Bedrock, begins with identifying errors: collecting the instances where Claude's summaries are inadequate. Failures worth capturing include:

- a critical legal detail left out, such as a termination clause
- context that was misunderstood
- legal terminology used inappropriately

The developer should save each flagged case together with the agreement it came from. These problematic examples become the training dataset in the next step, where each original document is paired with a corrected summary.